Before approving a wine-pairing assistant, a restaurant group's finance manager asks for a monthly estimate. The developer expects 20 million input tokens and 2 million output tokens on Claude Sonnet 4.6.

Claude Sonnet 4.6 costs $3 per million input tokens and $15 per million output tokens, so the base figure is $60 plus $30, or $90. Two features change the arithmetic. The Batch API discounts input and output by 50%, which would bring the same volume to $45. Prompt caching, which stores a repeated prompt such as the wine list for reuse, has its own rates on this model, per million tokens:

| Cache operation | Price |
| :---- | :---- |
| 5-minute cache write | $3.75 |
| 1-hour cache write | $6 |
| Cache read | $0.30 |

The $0.30 read price is specific to Claude Sonnet 4.6, since cache read rates differ by model.